**Q: We have marks in Europe and the UK and patents in Japan. Am I right that the ip-legal onboarding isn't limited to US rights?**

You're right. The cold-start interview in the claude-for-legal ip-legal plugin prompts for several regions. For marks, it asks about the US (USPTO), the EU (EUIPO), the UK (UKIPO), which Madrid member states, national filings elsewhere, or common-law only. For patents, it lists the US, the EPO, PCT national phase countries, and any specific jurisdictions that matter, naming Germany, Japan and China as examples. For enforcement, it asks whether you act at US federal or state level, outside the US, through watch services, or only reactively when something crosses your desk.